# Code review: a secret rotation job for a Claude Tag credential

The job below rotates a `bearer` credential in a Claude Tag bundle through the Claude Tag API (beta, Claude Enterprise plan). A credential lets Claude call a service without seeing the secret. This one was created with two headers, `Authorization` and `X-Account`.

```bash
curl -X POST \
  "https://api.anthropic.com/v1/organizations/claude_tag/bundles/$BUNDLE_ID/credentials/$CREDENTIAL_ID" \
  -H "content-type: application/json" \
  -H "x-api-key: $ANTHROPIC_API_KEY" \
  -H "anthropic-version: 2026-10-21" \
  -H "anthropic-beta: experimental-claude-tag-2026-10-21" \
  -d @- <<EOF
{"auth": {"type": "bearer", "headers": [
  {"name": "Authorization", "value": "Bearer $NEW_BILLING_API_KEY"}
]}}
EOF
./revoke-old-key.sh   # the team's own script
```

**What is right.** A `POST` to the credential's URL with a new `auth` object is the way to rotate. An earlier draft used `DELETE` on that URL followed by `POST /bundles/{bundle_id}/credentials` to add a new credential. Updating is the better choice, because a delete removes the credential and its secret with no undo.

**Comment 1: a header is lost.** The `headers` list in the update replaces the existing list. After this request, `X-Account` is gone. Send both headers:

```json
{"auth": {"type": "bearer", "headers": [
  {"name": "Authorization", "value": "Bearer $NEW_BILLING_API_KEY"},
  {"name": "X-Account", "value": "$BILLING_ACCOUNT"}
]}}
```

**Comment 2: nothing checks where the secret goes.** The hosts and settings may differ from what the author remembers, since someone might have edited them. Begin with a `GET` on the same URL, which returns the credential without its secret, and compare the result with the expected values.

**Comment 3: the revocation comes too soon.** It can take about a minute for Claude to switch to the new secret. Delay `revoke-old-key.sh` by a few minutes.